**The `wag` credential is not an off switch**

A `wag` credential and its vault, used by workload authorization grants (beta) in self-hosted Claude Managed Agents, should stay in place when you stop an agent. If either is deleted or archived, running sessions call the MCP server with another credential or with none. Revocation at the authorization server is also slow to bite: an issued token can work until it expires even when revoked. The servers reuse a session's token until it nears expiry, for an hour at most.